Some organizations publish a Linked billing app (Claude Platform OAuth, beta) without Anthropic reviewing it, and later edit the live app without any change triggering a review. For most organizations, publishing leads to the **In review** status, and so does changing a live app's name, logo, homepage, or redirect URIs. The exemption depends on how the organization that owns the app pays: it applies when Anthropic invoices that organization for its API usage, an arrangement called invoiced billing.